**Quick way to message Claude from a terminal without writing a script?**

Use `ant`, Anthropic's command-line interface (CLI) for Claude Platform. An install script sets it up:

```bash
curl -fsSL https://platform.claude.com/install/ant.sh | sh
```

After that, `ant messages create` sends a request to the Messages API. Here is a one-message call to Claude Opus 5.6:

```bash
ant messages create \
  --model claude-opus-5-6 \
  --max-tokens 1024 \
  --message '{role: user, content: "Hello, Claude"}'
```

Three flags carry the request. `--model` takes the model ID, `--max-tokens` is set to 1024 here, and `--message` holds the role and content of your turn. Notice that the keys and the `user` value inside the single-quoted message are written without double quotes.